**Empty checkboxes that Claude ticks as it works**

Lines that start with `- [ ]` and get marked one after another in Claude's response tell both Claude and the developer which parts of a long job are complete. An Agent Skill (a folder of instructions whose entry point is `SKILL.md`) gets this behavior by supplying the list in a code block and telling Claude to copy it. The device is called a workflow checklist, and it is meant for especially complex workflows.

````markdown
Copy this checklist and track your progress:

```
Research Progress:
- [ ] Step 1: Read all source documents
- [ ] Step 2: Identify key themes
```
````